SEP-1577 (created 2025-09-30) considered, as an out-of-scope follow-up, letting a Model Context Protocol (MCP) client call other MCP servers' tools in an agentic loop during sampling (a server's request for model output). It noted that this technically needed no spec change. The end user would allowlist tools, for example in a tool selection UI within the sampling approval flow that auto-enabled same-server tools by default. The SEP warned of high potential for privacy leaks or abuse, possibly requiring a classifier: a user who approved Gmail MCP tool delegation by mistake would expose private emails to the server through sampling.